**`Cannot use both --append-system-prompt and --append-system-prompt-file`**

This message is what Claude Code v2.1.281 and v2.1.282 exit with when a self-hosted runner's wrapper script places `--append-system-prompt` after `"$@"`, as here:

```bash
exec "$CLAUDE_RUNNER_CLAUDE_BIN" "$@" --append-system-prompt "$(cat /opt/team-instructions.md)"
```

Versions before v2.1.281 show no error for the same command, but the wrapper's text replaces the prompt sent by Anthropic's control plane. Either case has two fixes: update to v2.1.283 or later before using the command, or put the text in the runner image's `CLAUDE.md`. This applies to self-hosted environments, which are in public beta on Team and Enterprise plans.